**`crossSessionInbound` and messages between Claude Desktop sessions**

`crossSessionInbound`, set to `refuse` in a receiving session, makes Claude Code drop messages that other Claude Desktop Code tab sessions send to it. Claude Code reports the refusal to the desktop app. Each such message is checked against the receiver's inbound controls, even when the receiver doesn't have the separate cross-session messaging feature. Before v2.1.234, Claude Code dropped every one of these messages to a receiving session without cross-session messaging.